**Annotating a member's input parameter**

To type the input of a browser action in your own driver, import the type that the SDK already provides. The beta browser toolset, which runs Claude's browser use tool from Python or TypeScript, hands each member (action) a typed input object along with the call context. `BetaBrowserNavigateInput` is one example. A Python driver finds these types in `anthropic.types.beta`, while a TypeScript driver gets them from `@anthropic-ai/sdk/resources/beta`.